The values 0.05, 0.80 and 0.15 are the defaults for alpha (the Type I error rate), power and expected dropout rate when a user leaves them unchanged. Claude is instructed to ask whether the user wants to customize them, with No as the default answer, and to request each value only after a Yes. These are the three optional parameters of the sample size calculation in Step 4 of the clinical-trial-protocol skill, found in Anthropic's anthropics/healthcare repository.